A band-name generator has a "weirdness" slider that feeds a randomness value into each request, plus two hidden settings that narrow the word choices. Pointing it at Claude Sonnet 5.6 yields 400 errors wherever the slider sits.

The slider and hidden settings map to the sampling parameters `temperature`, `top_p` and `top_k`. A Messages API request to Claude Sonnet 5.6 that includes any of the three can return a 400 error. The rule is to omit them, so dropping one while keeping the others isn't enough. A clean Python request has none:

```python
client.messages.create(
    model="claude-sonnet-5-6",
    max_tokens=4096,
    output_config={"effort": "medium"},
    messages=[{"role": "user", "content": "Suggest ten strange band names"}],
)
```

If a framework or gateway adapts requests by model ID, use a release that recognizes `claude-sonnet-5-6`. Otherwise it might send settings that the model rejects.